Messages that are waiting for Claude's reply in a Claude Desktop chat were affected by a rollback on 2026-12-10. Among the general changes of v19.9903.0, the version that shipped with Claude Code 2.1.341, one took back a control on those messages. What it reverted was their Edit button.